"Resources will be created with" heads the block near the top of the plan that `ant apply` (`ant` CLI 1.30.0 or later) prints before it creates Claude API resources. The block lists `credentials`, `host`, `organization`, and `workspace`. A preview follows with one row per file and a total, and in an interactive terminal the command waits for your approval.

```text
Resources will be created with
  credentials   API key (ANTHROPIC_API_KEY)
  host          api.anthropic.com
  organization  1b0c2a4d-6c1f-4f0e-9a57-2e8d1c3b4a5f
  workspace     wrkspc_01JwQvzr7rXLA5AGx3HKfFUJ

Preview  ./claude-lock.json (new)

± Name                    Plan
+ ./agents/summarizer.md  create

Resources  + 1 to create

Apply these changes? (y)es / (n)o / (d)etails
```